The manage-catalog skill in Store Manager for Horoshop by MakeBox, a plugin listed in the Claude marketplace, finds and edits Horoshop (Хорошоп) products and categories. According to the listing, it can create products and change names, prices, old prices, discounts, availability or stock per warehouse, images, stickers and SEO. The plugin's listing says the seller approves every change.